**Q: Is the 20-agent cap in Claude Managed Agents shared between subagents and workflows? Also, what's allowed in those lists?**

The cap applies per list. A `multiagent_20261001` block has `workflows.predefined_agents` and `subagents.predefined_agents`, and each holds up to 20 agents. An entry points to an agent you created, or to the agent itself:

```json
[
  { "type": "agent", "id": "agent_01Lm4cV8yQ2tNs7XbKdR5h" },
  { "type": "self" }
]
```

When you read the agent back, the `self` entry appears as the agent's own `id` and `version`. What neither list takes is a different agent that has `multiagent` set, so a second orchestrating agent can't be listed as a subagent or as a workflow agent. Managed Agents is in beta, and Amazon Bedrock doesn't offer this block type.